**Do Onyx guardrails reach our Claude deployments?**

*Onyx already governs our agents elsewhere. Does Claude fall outside it?*

Claude can be brought in. Onyx Security is an AI control plane that gives enterprises observability, security, and governance over AI agents across SaaS, cloud, endpoint, and code. Its integration with the Claude Compliance API, the interface security platforms use to monitor Claude activity, extends Onyx's guardrails and audit trail to Claude deployments. With it, security teams can monitor usage, enforce policies, prevent data exfiltration, and meet compliance requirements. The Compliance API is available to Claude Enterprise plans and Claude Platform customers, and the Onyx Security setup guide covers the connection. On Claude Enterprise, the Primary Owner must enable the API first.